Earlier in the afternoon Mei, a student learning Rust, asked Claude Code a quick side question about lifetimes. Now she needs the answer again. She has been copying such answers into a notes file because she did not know how to see them a second time.

The `/btw` command, which handles side questions in Claude Code, can show them again. Version 2.1.212, released on July 17, 2026, changed bare `/btw`, meaning the command typed with nothing after it, to reopen the side-question panel on the most recent exchange so that earlier answers can be browsed. Mei types only:

```
/btw
```

The panel opens on her latest side question, and from there she browses back to the answer about lifetimes.